Grace, a data engineer, leaves a Claude Code conversation open over lunch, knowing that her company's short-lived machines are torn down at scheduled times. She asks the platform team whether she must start over when she returns.

She can carry on if the team passes `--retire-at <epoch-seconds>` to the runner, the process that executes sessions in a Claude Code self-hosted environment (public beta on Team and Enterprise plans, off by default). At the retire time, the runner stops taking new work. It then releases each active session through the same release path that the `--release-idle-session-min` flag uses. Once all its sessions are released, it exits 0.

A released session resumes on a fresh runner when the user sends the next message, so Grace simply types her follow-up. A turn still running when the host is killed is lost.